Monthly API credits are a benefit included with three Claude plans: Claude Max, Claude Ultra, and Claude Team. Each of these plans comes with credits, provided every month, for use with the Claude API. On the Claude Team plan, the credits for all seats are combined into a single monthly balance for the team, capped at $500.